# Decision guide: where to look when Claude Tag reports `injection failed` with HTTP 502

Claude Tag's federated agent access lets Claude reach your systems with an identity token that Anthropic issues. Three connection types hand that token to another service in exchange for access, and when the service refuses, Claude reports the same thing for all three: `injection failed` with HTTP 502. Choose where to look by the kind of connection that failed.

**An AWS role.** Open CloudTrail and find the `AssumeRoleWithWebIdentity` event for the role. Its error code tells you why STS, the AWS service that issues the credentials, refused them; the underlying problem is the trust between the role and Anthropic's issuer. Should the reason mention a refused sign-in while no event turns up, examine the settings behind both `InvalidIdentityToken` and `AccessDenied`.

**A Google Cloud identity.** Claude's message doesn't name the check that failed. Three causes are possible: the workload identity pool's provider or its attribute condition rejects the token, the federated identity isn't allowed to act as the service account you named, or a VPC Service Controls perimeter blocked the request. A perimeter refusal lands in the Policy Denied audit log of the project holding the pool or the service account, and adding an ingress rule fixes it.

**An authorization server.** Search your server's log for a `POST` to the token endpoint that got a 4xx, usually this body:

```json
{"error":"invalid_grant"}
```

That response means the server did not accept Claude's identity token as a JWT bearer assertion. Because Claude ignores `error_description`, have the server write its reasons to its own log instead of the response.